**Adaptive thinking alone doesn't always return readable reasoning**

*An older integration of mine printed Claude's reasoning once thinking was enabled. Isn't `{"type": "adaptive"}` enough for a streamed Messages API call?*

Not on many models, which omit the reasoning summary unless you request it. The `display` setting inside the `thinking` parameter controls this. Its default is `"omitted"` (no text) on Claude 4.7 and later models and on Claude Mythos Preview. Set it to `"summarized"`, as in this Anthropic Python SDK request:

```python
client = anthropic.Anthropic()

with client.messages.stream(
    model="claude-opus-5-6",
    max_tokens=20000,
    thinking={"type": "adaptive", "display": "summarized"},
    messages=[{"role": "user", "content": "Compare two ways to shard a table."}],
) as stream:
    message = stream.get_final_message()
```

When Claude thinks, the summary travels in `thinking_delta` events. On Claude Opus 5.6 it arrives after the reasoning ends.